A status page for a hiking-route planner's engineers has a column titled "whose key?" beside each address that Anthropic notifies. The developer expects to fill it from the API and can't find a property to read.

None exists. These addresses are organization webhook endpoints, in beta on the Claude API. When the default workspace uses a customer-managed encryption key, an endpoint's `name`, `description`, and signing secret may each sit under Anthropic's key or under yours, and no field shows which.

The answer follows from request history. Endpoints created after your key took effect have all three values under it. On older ones, `name` and `description` moved at the first update afterward, and the secret moved when it was replaced. The team can log those requests itself. Where history is unknown, updating the endpoint and replacing its secret settles it, with the old secret ending immediately.